**Q: Hill-climb on my Claude app's eval is done. Do leftover ideas belong in the final report?**

They do. After an eval hill-climb (rounds of changing a Claude-powered app and re-running a fixed eval), list the concrete levers still on the table, and do it without waiting for someone to ask whether there's more. Entries should be specific, for example:

- `effort=medium` looked promising on latency, but the prompt wasn't re-tuned for it.
- The `summarize` tool description is still vague.
- The judge, the model grading the outputs, could move to `claude-sonnet-5-6`.

Also include any idea that seemed to need a bigger change than the hill-climb's target allowed.